**Seeing a member's effective limit and spend alongside an increase request**

A spend limit increase request in the Claude API can carry the same per-member report row that `GET /spend_limits/effective` provides. The row gives the effective limit (`amount`), the spend so far (`period_to_date_spend`), the `currency` and the `period`, along with `actor`, `auto_raise`, `scope`, `source` and `spend_limit_id`. Its type is `SpendSummary`, and it appears under `spend_summary` in the `SpendLimitIncreaseRequest` object, where the value can also be `null`.